`max_tokens` in an advisor tool definition (`advisor_20260301`, beta Messages API on Claude Platform) does more than cap the advisor's thinking and text per call. When the field is set, the API also passes the advisor its remaining-token budget, so the advisor shapes its output toward the cap. When the field is omitted, the advisor model's default output cap applies and the API doesn't pass a budget. The smallest accepted value is 1024.